To refresh the tracker for a particular country's expansion project, a user of Anthropic's employment-legal plugin (in the claude-for-legal GitHub repository) adds the country name after the command, as in `/employment-legal:expansion-update Germany`. Someone who leaves out the country types only the bare command:

```
/employment-legal:expansion-update
```

If more than one tracker exists, the user is then asked which country they mean. Both forms invoke the plugin's `expansion-update` skill, whose argument hint is `[country name]`.